Users of a sewing-pattern assistant often upload a corrected pattern mid-chat. To save space, the app removes the earlier version as soon as the new one arrives. The developer assumes this is harmless, since the server already remembers the conversation in which the first pattern appeared.

The assumption is wrong for message threads, the Claude Messages API beta (header `message-threads-2026-08-12`) that keeps a conversation on the server so later requests send only new messages. A thread holds files by reference. It points to the first pattern rather than containing it, and because a thread is append-only, the turn that mentions that file stays in the conversation.

Every file the conversation uses must therefore remain available, including superseded versions. The app should track which files each conversation has used and keep all of them while that conversation can continue.